Skipping the first-use login prompt in the Claude Code CLI takes two conditions together. The `ANTHROPIC_API_KEY` environment variable must be set, and you must approve that key when Claude Code asks whether it should use it. Otherwise, the first run asks you to log in. That first run happens from inside a project directory (written here as `your-project`) with the `claude` command:

```bash
cd your-project
claude
```